**Test plan for a Claude Managed Agents tool loop in Python**

Use these cases to check that a client behaves like Anthropic's reference custom tool loop (Python 3.11 or later, `anthropic` 2.19.0 or later, beta sessions API). That loop keeps one asyncio task per (step, call ID) pair, where a step is an approval prompt or a tool run. After loading history and after each streamed event, it cancels tasks whose step no longer applies and starts any that are missing.

1. **Queued approval.** Feed a `user.tool_confirmation` with no `processed_at`. The prompt stays open, because the server can still drop a queued confirmation.
2. **Conflicting approvals.** Feed a processed `deny`, then a processed `allow`, for one call. The state remains `deny`, since `states.setdefault(event.tool_use_id, event.result)` keeps the first processed decision.
3. **Call closed elsewhere.** While a custom tool runs, feed a `user.custom_tool_result` for it. The running task is cancelled.
4. **Subagent ends silently.** Feed `session.thread_status_terminated` with no result event. Every call with that `session_thread_id` is dropped, because the stream can show only the thread's status when the server closes a subagent's call. Repeat with `session.thread_status_idle`: calls are dropped unless `stop_reason.type` is `requires_action`.
5. **Idle but waiting.** Feed `session.status_idle` with `requires_action`. The turn is not finished. With any other stop reason it is finished and pending calls are cleared.
6. **New work.** After a finished turn, feed `session.status_running`, `user.message` or `user.define_outcome`. The finished flag resets.
7. **Session gone.** Feed `session.status_terminated` or `session.deleted`. No calls remain pending.
8. **Stream faults.** Raise `APIError` from the stream with 408, 409, 429, 500 and 200, the status of an error event inside the stream. Each causes a reconnect after a 1-second sleep. Any other 4xx is raised.